A bookkeeping app should hand its customers an Excel file of monthly expenses. The developer has told Claude which spreadsheet capability to use, but a reviewer notices that her Messages API request has no `tools` parameter.

The capability is an Agent Skill, a package of expertise listed in `container.skills`, and Agent Skills in the Claude API require code execution. Claude builds the document by running the Skill's code. Two conditions follow: `tools` must enable the code execution tool, and `model` must be a model that supports that tool. The corrected Python SDK call uses `claude-opus-5-6`:

```python
response = client.messages.create(
    model="claude-opus-5-6",
    max_tokens=16000,
    container={
        "skills": [{"type": "anthropic", "skill_id": "xlsx", "version": "latest"}]
    },
    messages=[{"role": "user", "content": "Create an expense spreadsheet with sample data"}],
    tools=[{"type": "code_execution_20260521", "name": "code_execution"}],
)
```